**Unblock other accounts in Claude Desktop on one laptop only. How?**

The person at that laptop does it in three steps: sign out of your organization, quit Claude Desktop, and delete this file from the app's application data directory:

```
saved-org-lock.json
```

That removes the block set by the **Block other accounts after a member signs in** switch in the Enterprise Admin Console, and the switch can stay on for your other devices. The removal isn't permanent, though. If a user signs in to your organization on that laptop while the switch is on, the block returns.